**Adding the next user message to a thread: which method name?**

Once a message thread helper exists, each new turn of the Claude conversation is one method call. The first call creates the message thread (a beta, server-side conversation store) and later calls continue it, identically in every SDK that has the helper. Only the spelling varies. Four languages use lowercase `send`: Python, TypeScript, Java and PHP, as in `$thread->send([...])`. C# and Go capitalize it, giving `await thread.Send(...)` and `thread.Send(ctx, anthropic.BetaMessageThreadSendParams{...})`. Ruby alone uses a longer name, `thread.send_message({...})`.